**Can I use refusal fallback middleware and Resumable Messages together?**

*Our production client has client-side fallback. I'd like to add resuming too. If setting `resumption` is a problem, could the SDK helpers' automatic resume get around it?*

No, both routes are ruled out. Client-side fallback is the beta Claude SDK middleware that retries a refused Messages API request on the next model in your list, and it can't be combined with Resumable Messages. That holds when `resumption` is turned on, and it also holds for the automatic resume in the SDK helpers.

Because the middleware is configured on the client and runs around every request that client sends, requests that need either form of resuming can't also use this middleware.